`videosdk-linux-qt-quickstart` is the Linux Qt project whose layout appears in the Zoom plugin's SDK wrappers guide (anthropics/knowledge-work-plugins). Its top level includes a run script, `run_qt_demo.sh`, and a `src/` folder. Inside `src/` are `CMakeLists.txt` with the Qt6/Qt5 build config, `config.json` with the session config, `include/` for SDK headers, `lib/` for SDK libraries, and `bin/` for build output, where the `VideoSDKQtDemo` executable is placed.